A marketing agency pays for a caption generator and several other connected apps. Its bookkeeper asks the caption generator's developer for one fallback limit that covers any app nobody has configured, and wonders whether the apps would split that amount.

Linked billing, the beta Claude Platform OAuth feature that charges apps' Claude API usage to the customer's Claude organization, has a default spend cap for this. A member with the Admin or Billing role opens the Linked platforms page in the Claude Console and, under **Default spend cap**, clicks **Set default** or **Edit**. The amount isn't shared: it applies in full to each linked app that lacks a cap of its own. To drop an app's own monthly cap, the member clicks the app, **Edit spend cap**, and then **Remove cap**. That app then falls under the default cap, or has no cap if there is no default.